Priya runs platform engineering at a logistics company. Her build jobs already receive signed identity tokens from an outside login system, and she wants her Anthropic organization to trust that system, with the decision recorded in code.

The Anthropic Terraform provider handles this with the `anthropic_federation_issuer` resource. It registers an external OIDC (OpenID Connect) identity provider, or IdP, that the organization trusts for the RFC 7523 jwt-bearer grant, in which a JSON Web Token (JWT) is presented as an assertion for token exchange.

The provider is in public beta, so breaking changes may require updates to her configuration. `terraform init` installs it from the Terraform Registry for any configuration that uses `source = "anthropics/anthropic"`. That is the only official source address, and a provider installed from any other address could read her Anthropic credentials.